The sample delegation prompt for Claude Fable 5 is two sentences long and guides how the model uses subagents, the agents to which it hands off subtasks:

```text
Delegate independent subtasks to subagents and keep working while they run. Intervene if a subagent goes off track or is missing relevant context.
```

Its first sentence limits delegation to independent subtasks, and its second names two reasons for stepping in.